**Telling a deliberate ruling from an open ask**

Marguerite prepares monthly reports at a consultancy. She wants to separate members' asks for more Claude spending room into those still open and those someone ruled on.

In the Claude API's beta organization endpoints, a spend limit increase request object has a `resolution` field describing how it was resolved. It is `null` while the request is pending. When the request was resolved in any way other than automatic approval, it looks like this:

```json
"resolution": {
  "type": "decision"
}
```

The `decision` type covers three cases: an approve or deny call to the API, such as Approve Spend Limit Increase Request; an admin's action in claude.ai; or an action by Anthropic. Because it covers denials as well as approvals, Marguerite reads `status` to learn the outcome.